A public library's vendor register has a field for governing terms, and the developer of its book-recommendation kiosk typed in "Microsoft." His reasoning was that the kiosk reaches Claude through Microsoft Foundry with the Hosted on Azure option, so only one company's rules could be involved.

The entry should name two companies. Anthropic's data use terms apply to calls to Claude through Foundry, and Microsoft's terms also apply to the library's use of Foundry. Switching to Hosted on Anthropic, the other hosting option, wouldn't change that, since both sets apply under either one.

For the Anthropic side, he can cite the Commercial Terms of Service (https://www.anthropic.com/legal/commercial-terms) and the Data Processing Addendum (https://www.anthropic.com/legal/data-processing-addendum). A customer that negotiated an agreement with Anthropic covering Foundry consults that agreement instead of those two documents.